The owner of a moving company describes the weekly figures he wants and asks what he will get back, and which part of the system does the arithmetic.

In Step 1 of the report-pack skill, part of Anthropic's Small Business plugin, Claude is told to invoke another skill, `report-builder`. That skill owns the spec (the definition of what the report contains), the data pull, the math and the workbook. The report-pack instructions say not to rebuild any of that work.

The input to `report-builder` is either the owner's description of the pack or the name of a pack saved earlier. Three things come out: a chat summary, an XLSX workbook and a saved definition. The mover can give a description the first time and refer to the pack by its name afterward.